**Security controls required for Red Team Access in the Claude Cyber Verification Program?**

There are six. To apply for Red Team Access, the Cyber Verification Program (CVP) tier for authorized penetration testing and exploit development, your organization must be able to attest that it has:

- phishing-resistant multi-factor authentication (MFA)
- API keys replaced at least every seven days
- company-domain accounts
- organization-controlled devices
- outbound network controls
- background checks

You also prepare evidence for the applicant category that describes you: in-house red team, cybersecurity or penetration testing firm, smaller testing firm, or government red team. Matching one of those categories doesn't guarantee approval. The tier is for organizations only, on Enterprise plans or the API.